Consider a harness whose subagent tool is described plainly and whose prompts never mention delegating. For Claude Fable 5.2, that setup likely needs no change. The opposite case is a harness that encourages delegation, spends a large share of its tokens on subagents, and sees more of them started than the work needs; there a new subagent tool description is most useful. Tool description changes should go into new conversations only, since changing `tools` on a resumed conversation can fail the prefix check.